Interleaved thinking, or thinking between tool calls, covers these Opus, Sonnet and Haiku models on Claude Platform:

- Opus: `claude-opus-5-6`, `claude-opus-5-5`, `claude-opus-5`, `claude-opus-4-8`, `claude-opus-4-7`, `claude-opus-4-6`
- Sonnet: `claude-sonnet-5-6`, `claude-sonnet-5-5`, `claude-sonnet-5`, `claude-sonnet-4-6`
- Haiku: `claude-haiku-5-5`

Two more models are supported under a condition. `claude-opus-4-5-20251101` and `claude-haiku-4-5-20251001` interleave only when the deprecated extended thinking is paired with the beta.